# How to set up, test and check a local copy of the Anthropic SDK for PHP

The Anthropic SDK for PHP gives PHP applications access to the Claude API. Its code is in the GitHub repository anthropics/anthropic-sdk-php, and the steps below follow the repository's CONTRIBUTING.md.

**1. Install the dependencies.** The repository manages its dependencies with Composer. Set it up with:

```sh
$ composer install
```

The bootstrap script is the alternative:

```sh
$ ./scripts/bootstrap
```

**2. Start a mock server.** Most of the tests need a mock server set up against the OpenAPI spec, the file that describes the API. The tool for this is Prism (stoplightio/prism on GitHub). Replace the placeholder path with the location of your spec file:

```sh
$ npx prism mock path/to/your/openapi.yml
```

**3. Run the tests.** Once the mock server is in place, use the test script:

```sh
$ ./scripts/test
```

**4. Lint and format.** Static analysis is done by PHPStan, and formatting is done by PHP CS Fixer. Each job has its own script. To lint:

```sh
$ ./scripts/lint
```

To format:

```sh
$ ./scripts/format
```

**5. Know the license terms before you contribute.** Contributing to anthropic-sdk-php means agreeing that your contributions are licensed under the Apache License, Version 2.0. The text of that license is in the repository's `LICENSE` file.